**The `[runner:warn]` line about certificates on the self-hosted runner**

A `[runner:warn]` line from Claude Code's self-hosted runner gives the number of certificates left out of the certificate file that the runner builds for Anthropic-managed git. It came with Claude Code 2.1.307, released October 21, 2026, which changed that file to filter its trusted certificates in the same way as the Claude Code CLI.